A hard cap on subagents is the core of budget enforcement in a production orchestration harness for the Claude API. The harness keeps a running total of every subagent launched during the whole session, rather than counting separately inside each call to the Workflow tool that fans work out. When a launch would exceed the cap, it refuses. The purpose is to stop a runaway plan from exhausting your quota, which matters because fan-out multiplies token usage.